A Claude Code turn that ends with `Claude stopped here · send a message to be asked again, or switch models` comes from a session with Remote Control connected, where the Fable usage-credits consent prompt was dismissed or closed unanswered. That ending can replace the usual one on the two "prompt to confirm went unanswered" messages. Other parts of the wording also vary. The model name follows the session, so Fable 5.2 produces `Fable 5.2 now uses usage credits` or `continuing on Fable 5.2`. An opening of `Fable 5 limit reached` in place of `Fable limit reached` comes from versions before v2.1.257.